Whether the words a user typed and the replies Claude gave show up in collected data depends on the route. In the stream pushed by OpenTelemetry logging, available for Cowork and Claude Code, their presence is governed by admin-configured content-capture settings. A Claude Enterprise reviewer who pulls transcripts over HTTPS finds prompts and responses included for on-machine and cloud sessions alike, through the local and remote session endpoints of the Compliance API.